Can you watch an app's Claude model requests and the tool uses that the API runs without touching the codebase? Yes: the Claude API can produce a span (a trace record) for each of those events and send it to a third-party observability platform that your organization picks. Coverage includes both Messages API requests and Managed Agents sessions. Keep in mind that delivered data leaves Anthropic, and the chosen platform's retention and access controls govern it from then on. The feature that does this is the Claude API's OpenTelemetry export.